The standard steps for responding to a leaked token also serve some research preview MCP tunnels in Claude Enterprise. On a tunnel whose page shows a **Beta token** or says "Use connect tokens for this tunnel," they handle an exposure of anything other than the Beta token, a Tunnels API key, a cluster, a host or an Owner's account. Those steps start with an Owner revoking the token. One exception takes priority: if a compromise case applies, follow the procedure for a compromised MCP tunnel instead.